A hobbyist podcaster who codes wants to combine his guests' Zoom audio and video into one stream as the conversation happens, with voices matching lips. It is a small weekend project, and he would like few moving parts.

Unified Mode in Zoom RTMS suits both needs. It uses one media WebSocket for all media types, alongside the signaling WebSocket that handles control. The Zoom plugin's RTMS connection architecture reference (partner-built, in anthropics/knowledge-work-plugins) suggests it in two cases: real-time audio+video muxing, meaning combining the two streams, where sync matters, and a simpler implementation for small projects.

His server would keep just two connections, signaling and media. The same reference recommends Split Mode in general, where each media type has a dedicated WebSocket, giving independent reconnection per media type, better reliability and fault isolation.